**Subagents and the Agent tool in the Claude Agent SDK**

A subagent is a secondary agent to which a main agent hands a specialized piece of work. In the Claude Agent SDK, the handoff goes through a tool called Agent. Every subagent carries instructions, tools and expertise of its own, so a main agent that coordinates a broad job can pass a financial question to a financial specialist instead of answering it directly.

Delegation follows a fixed sequence. The main agent decides that a subagent suits the task and calls the Agent tool. That tool runs the subagent in a context separate from the main conversation. Once the work is done, the results return to the main agent, which resumes processing from there.

Three advantages come from this arrangement:

1. *Specialization.* Each subagent acts as the expert for one domain.
2. *Separate context.* A subagent has a conversation history and a tool set that are its own.
3. *Parallelization.* Several subagents can run at the same time, each handling a different aspect of the task.

The chief of staff agent in the Claude Cookbook (published September 12, 2025) illustrates the idea in Python. It serves the CEO of a 50-person startup, and it routes a question about hiring five engineers to a subagent named `financial-analyst`.

Readers of older code will meet a different name. Before claude-agent-sdk 0.2 this tool was called `Task`. `Agent` is the current name, and the SDK continues to accept `Task`, so both words refer to the same delegation tool.